**File hosts in the Claude developer portal**

**File hosts** is where a developer requests Anthropic's approval of the hosts used for a Claude connector's file transfers, which use an experimental MCP extension. With an account that can manage the listing:

1. Go to claude.ai/directory/manage, open the connector, and select the **Settings** tab.
2. Under **File hosts**, click **Add hosts** (**+**).
3. Enter the hosts.
4. Click **Submit for review**.

If **File hosts** says that requests aren't available for the organization, email the listing's name and hosts to `directory@anthropic.com` instead.